An operations script logs only "403" whenever it fails to retire a bot identity, and Hana, the developer on call, cannot tell one failure from another.

The Claude API puts a more specific code in the response body. For the Archive Service Account endpoint, `POST /v1/organizations/service_accounts/{service_account_id}/archive`, two error codes are listed, and both arrive with HTTP status 403:

- `api_key_requester_unconfirmed`
- `sandbox_egress_restricted`

Each one appears as the value of `error.details.error_code`. Because the status is identical, Hana changes the script to parse the body and log that field next to the status.

These two codes are not the only possible failures. Any method can also return the general HTTP errors, and this endpoint rejects the request with 400 when a live (non-archived) federation rule still targets the service account being archived.